**How does the tax side of Anthropic use Claude? I'm curious whether the answers come with anything to back them up.**

They do, according to Alice Fong's May 2026 article on Anthropic's finance team. She reports that the tax and treasury team uses Claude Cowork to answer transfer pricing, R&D credit and nexus questions, and that the answers carry primary-source citations. The team also runs indirect-tax and cash reconciliations, which Fong says follow the same skill pattern as accounting. Accounting, in her description, uses Claude Cowork for general-ledger-to-subledger and bank reconciliations, with breaks classified and reviewer commentary drafted as a first pass.